**Can I break artifact activity down by user or by product in the Claude API's beta organization analytics?**

Yes, through the `group_by[]` parameter. The beta organization Analytics API defines the allowed dimensions in `BetaAnalyticsArtifactGroupBy`: `"product"`, `"rbac_group_id"` and `"user_id"`. Grouping by product, for instance, looks like this:

```
group_by[]=product
```

Without grouping, an artifact activity row covers one (`artifact_type`, `is_shared`) bucket on a given day. With grouping, each row is further split by the flat group keys, and the counts are scoped to that cut. Under `user_id` grouping, then, a count refers to one user's share of the bucket rather than the whole bucket.